A usage dashboard for a product description writer claims that every streamed reply from `claude-opus-5-6` is one token long and never finished. The dashboard reads its numbers from the first event alone.

That event, `message_start`, describes the reply before any text exists. In a basic Claude Messages API text stream, its message has `"content": []`, `"stop_reason": null` and initial usage such as `{"input_tokens": 25, "output_tokens": 1}`. The `content_block_start` that follows opens a text block with `"text": ""`. The outcome arrives near the end:

```sse
event: message_delta
data: {"type": "message_delta", "delta": {"stop_reason": "end_turn", "stop_sequence":null}, "usage": {"output_tokens": 15}}
```

The dashboard can take `input_tokens` from `message_start`, then `stop_reason` and `usage.output_tokens` from `message_delta`. Token counts in `message_delta` are cumulative, so when several such events arrive, the latest figure replaces the earlier ones and they are not summed.